**Why a pricier model can cost less in an agent**

Two models can run the same multi-turn agent on the Claude API, one with a low per-token price and one with a high one. If the more expensive model finishes the job in fewer turns, its total bill for that job may be lower. Comparing price lists would point to the wrong choice in that case. The comparison that holds up adds all spending for a finished job, which is why agent cost optimization measures cost per task rather than cost per token.